"Send your sign-in request" is the step of connector sign-up with Claude (beta) in which your authorization server asks `auth.claude.com` who the person is. It makes five changes to the standard sign-in request:

* The redirect URI points to your authorization server.
* `state` is the random value under which you saved Claude's request, replacing the one that the standard flow's sample code creates.
* The `nonce` and code verifier are stored under that random value.
* No value from Claude's request is reused.
* `scope` doesn't include `offline_access`.